**Web search tool eligibility by version**

The `web_search` tool in the Claude Messages API returns real-time web search results in the API response and is eligible for zero data retention (ZDR) and HIPAA readiness. Versions `web_search_20260209` and later are an exception by default: they use dynamic filtering, which relies on code execution, so they aren't eligible for Legacy ZDR, Enterprise Frontier Safeguards ZDR (beta) or HIPAA readiness. This setting on the tool turns dynamic filtering off:

```json
"allowed_callers": ["direct"]
```